**Q: Our internal root certificate is already trusted on every machine. That should be enough for Claude Code's TLS connections to accept it, shouldn't it?**

Trust alone stopped being enough in Claude Code 2.1.347. A breaking change in that release made TLS refuse trusted root and intermediate certificates in two cases: when the certificate isn't marked as a certificate authority, and when it is limited to another use.

Check the intermediates as well as the root, since the rule covers both. A certificate that falls into either case needs to be reissued. After reissuing it, remove the old copies too, because Anthropic's changelog gives both steps as the fix.